Taking a person out of one Claude Platform workspace while keeping them in the organization requires checking a dropdown first. On the Members page of the Claude Console, set **Workspace** to the workspace in question; if it is left on **All**, the removal applies to the organization instead. Then go to the end of that person's row, open the three-dot **More actions** menu, pick **Remove member**, and confirm with **Remove**.